**`/v1/oauth/token` as an EKS setup check**

`https://api.anthropic.com/v1/oauth/token` is the Claude API endpoint that performs a Workload Identity Federation exchange. Calling it with cURL from inside an EKS pod verifies the setup. The JSON body uses the `jwt-bearer` grant type, carries the pod's projected token as `assertion`, and lists the rule, organization, service account and workspace IDs.

```bash
JWT=$(cat "$ANTHROPIC_IDENTITY_TOKEN_FILE")

curl -sS https://api.anthropic.com/v1/oauth/token \
  -H "content-type: application/json" \
  -d @- <<JSON
{
  "grant_type": "urn:ietf:params:oauth:grant-type:jwt-bearer",
  "assertion": "$JWT",
  "federation_rule_id": "$ANTHROPIC_FEDERATION_RULE_ID",
  "organization_id": "$ANTHROPIC_ORGANIZATION_ID",
  "service_account_id": "$ANTHROPIC_SERVICE_ACCOUNT_ID",
  "workspace_id": "$ANTHROPIC_WORKSPACE_ID"
}
JSON
```